**Release status of progress updates**

Progress updates, the between-tool notes that models such as Claude Fable 5.1 return as `thinking` blocks, carry beta status on each of seven platforms:

1. Claude API
2. Amazon Bedrock
3. Amazon Bedrock (bedrock-runtime)
4. Claude Platform on AWS
5. Claude Models on Google Cloud (Anthropic managed)
6. Claude Models on Google Cloud (Google managed)
7. Microsoft Foundry

The feature is eligible for zero data retention (ZDR), with the caveat that restrictions apply to Covered Models.